**We plan to replace our OAuth app's operator service account. Can the old one keep serving customer traffic while we roll out the new secret?**

Don't plan on it. In Claude Platform OAuth linked billing (beta), a request that bills a customer must authenticate as the app's operator service account or with a customer's access token. Once replaced, the former operator is refused with 403 `user_profile_not_billable` if it operates no OAuth app. Falling back to an API key that isn't bound to a service account produces the same refusal from the Claude API.

If these 403s appear during your rollout, the repair is in the request: switch it to the current operator service account, or send the customer's access token. Asking customers to link their organizations again won't help, because the credential is the cause.